The 2026 State of AI Agents Report says that AI usage is concentrated in predictable places. By its account, deployment succeeds where model capabilities are strong, deployment barriers are low and employee adoption is quick. Tasks see minimal adoption when they require regulatory approval, dispersed tacit knowledge or capabilities that AI can't handle.